**When I redirect a user to Zoom with PKCE, the secret verifier goes in the authorize URL, doesn't it?**

It doesn't; only the challenge goes there. In the PKCE (Proof Key for Code Exchange) example from the zoom-oauth skill in the partner-built Zoom plugin (anthropics/knowledge-work-plugins), `pkce` holds a random `verifier` and its SHA-256 hash, `challenge`. The URL carries `response_type=code`, `client_id`, `redirect_uri`, `code_challenge` and `code_challenge_method=S256`:

```javascript
const authUrl = `https://zoom.us/oauth/authorize?` +
  `response_type=code&` +
  `client_id=${CLIENT_ID}&` +
  `redirect_uri=${REDIRECT_URI}&` +
  `code_challenge=${pkce.challenge}&` +
  `code_challenge_method=S256`;

// Store pkce.verifier in session for callback
```

As the comment says, the verifier is stored in the session so that it is available for the callback.